**A score that more than doubled**

An evaluation score of 3.92 became 7.86 in a test of a prompt for Claude. The improvement came from adding guidelines, that is, a list of qualities the output should have. The prompt in question generated an athlete's meal plan for one day, and the result is reported in the Claude with Google Cloud's Vertex AI course on Claude Academy as evidence that being specific can have a dramatic impact.